Pull requests from a fintech team's coding agent keep arriving without tests, and the lead wants the standing instructions changed without rebuilding the agent from scratch. In Claude Managed Agents, the system prompt is set on the agent object, so the fix is an agent update. The Ruby SDK method takes the agent ID as a positional argument, then the agent's version and the field to change as keywords:

```ruby
updated_agent = client.beta.agents.update(
  agent.id,
  version: agent.version,
  system_: "You are a helpful coding agent. Always write tests."
)
puts "New version: #{updated_agent.version}"
```

The keyword is `system_:` with a trailing underscore, the Ruby SDK's way of not shadowing `Kernel#system`. Because this update changes the agent, it creates a new version, and `updated_agent.version` reports it. The team uses that value when naming the version for new sessions.